**Our tunnel's page in claude.ai reads "This is a beta tunnel". Which tunnel client errors mean an ordinary upgrade won't do for a Claude Enterprise MCP tunnel like this?**

Two messages send a research preview tunnel to the procedure called Upgrading from research preview:

- `is below minimum supported version`, when the tunnel stack is on a release before 3.0.0
- `invalid credential`, when the tunnel is for chart 2 or earlier and is marked "This is a beta tunnel"

In all other cases, `is below minimum supported version` is fixed by upgrading to the latest release. Signs of a research preview tunnel on its page include a **Beta** badge, **Beta token**, or no **Connect tokens** section.